**Why a permission prompt still appears after a prompt hook passes**

A user of Claude Code may see a permission prompt for an action even though a prompt hook, in which an LLM evaluates the event, raised no objection to it. This is the expected behavior. A passing verdict only means the action follows the path it would have taken with no hook configured, and that path includes any permission prompts. The response that produces this outcome is `ok: true`.